Sorting imports for a Claude Managed Agents (beta) session in Rust follows a split between money and sessions. The two types that express an amount and its currency come from the parent module, `anthropic::types::beta`. The types that describe the session being created, covering its parameters, its budget and its async tools setting, come one level down from `anthropic::types::beta::sessions`. Listed one per line for the Anthropic Rust SDK:

```rust
use anthropic::types::beta::BetaCurrency;
use anthropic::types::beta::BetaMonetaryAmount;
use anthropic::types::beta::sessions::BetaManagedAgentsBudget;
use anthropic::types::beta::sessions::BetaManagedAgentsSessionAsyncToolsParams;
use anthropic::types::beta::sessions::SessionCreateParams;
```